Three capabilities are needed for an assistant that schedules reminders through the Claude API: knowing what the date and time are now, adding a span of time to a date, and recording the reminder itself. The Claude Academy course "Building with the Claude API" meets each need with a separate tool in its Python reminder system. The present moment comes from `get_current_datetime`, date addition is handled by `add_duration_to_datetime`, and the reminder is created by `set_reminder`.